**How to turn an existing MCP server into a Claude Desktop extension**

A desktop extension is a .mcpb package that installs a local Model Context Protocol (MCP) server into Claude Desktop. These steps take a server you already have and produce one.

1. Confirm the server type. Desktop extensions accept Node.js, Python and binary MCP servers. Node.js servers run on the environment built into Claude Desktop, so your users need no separate Node.js installation.

2. Create a `manifest.json` file in the server's directory and fill in the required metadata.

3. Flag secrets in the manifest. Any configuration field that holds an API key or similar value should carry this setting:

```
"sensitive": true
```

Claude Desktop encrypts flagged values automatically, using Keychain on macOS, Credential Manager on Windows, and the distribution's keychain manager on Linux.

4. Package the server:

```
mcpb pack
```

5. Install the result as a custom extension. In Claude Desktop, open Settings > Extensions, click "Advanced settings", and locate the Extension Developer section. Click "Install Extension…", choose your .mcpb file, and follow the prompts.

6. Debug if something misbehaves. Switch on debug logging in Claude Desktop settings, then read the extension's logs in the Extensions settings panel. For problems at the protocol level, the MCP debugging guide has troubleshooting help.